**Email to the Identity Team: What We Need for MCP Tunnel Federation**

Subject: OIDC details for our MCP tunnel host

Hi Marek,

We are deploying MCP tunnels, a Claude Platform research preview, with Docker Compose. The recommended option is programmatic access, where a setup component authenticates through Workload Identity Federation. I have four questions for your team.

1. **Does the host have an OIDC identity provider?** A cloud VM metadata server or SPIFFE would qualify. Without one, programmatic access is unavailable and we fall back to manual provisioning: we copy the tunnel token from the Claude Console, generate a CA and server certificate ourselves with `openssl` 1.1.1 or later, and register the CA in the Console.

2. **Who creates the federation rule?** If I create the tunnel in the Console, I turn on **Set up programmatic access** while doing so. If we let setup create the tunnel, one of us has to add the rule directly on the Workload identity page, `platform.claude.com/keys/workload-identity`.

3. **Which issuer, subject and audience should we use?** The issuer must be registered and the rule needs its subject set. We then mint a JWT on the host and pass it as `ANTHROPIC_IDENTITY_TOKEN`. The audience we ask for when minting has to match the rule's audience, so please send me the exact string.

4. **Which workspace will the rule be scoped to?** For the organization's default workspace, nothing extra is needed. For any other, I have to set this, because setup uses the default workspace when it is missing:

```bash
export ANTHROPIC_WORKSPACE_ID=wrkspc_...
```

The answer also decides where an auto-created tunnel ends up, since it is created in the workspace that setup uses.

Thanks,
Lena